**Q: I'd love a Claude agent that looks things up and then makes tables and charts from them. What do I enable, and what infrastructure do I host for the Python?**

Enable web search and code execution, Anthropic's research agent pairing:

```json
{
  "tools": [
    { "type": "web_search_20260209", "name": "web_search" },
    { "type": "code_execution_20260521", "name": "code_execution" }
  ]
}
```

Web search finds the sources. Code execution handles analysis and synthesis: Claude writes Python that processes, tabulates or visualizes the data it found. As for hosting the Python, code execution runs server-side, so your application has no client-side sandbox to manage.